A lab manager has exports from several instruments, and each one labels its results differently. She wants a single format in which a field means the same thing whichever machine produced it, so that her team can compare results without translating column names by hand.

The Allotrope Simple Model (ASM) fits that need. It is a JSON-based standard for representing laboratory instrument data with semantic consistency, which means the data is written in JSON and its terms keep a consistent meaning. Anthropic describes ASM in the ASM schema overview, a reference file of the instrument-data-to-allotrope skill. That skill belongs to the bio-research plugin in the knowledge-work-plugins repository on GitHub, and the overview is at `bio-research/skills/instrument-data-to-allotrope/references/asm_schema_overview.md`.